# Scenario: a second EKS cluster needs access to the Claude API

A team runs its inference service in one Amazon EKS cluster and authenticates to the Claude API with Workload Identity Federation (WIF). Its pods skip AWS STS and read a Kubernetes-projected service-account token from disk. The team now copies the deployment, with the same namespace and service account names, to a new cluster, and it also plans a Lambda function.

**What stays the same.** The token's `sub` claim is composed as `system:serviceaccount:<namespace>:<service-account-name>`. With service account `inference-worker` in namespace `inference`, both clusters produce `system:serviceaccount:inference:inference-worker`. The claim layout is identical as well: `aud` is the array `["https://api.anthropic.com"]`, a `kubernetes.io` object holds `namespace` and `serviceaccount` (with `name` and `uid`), and `iss`, `exp`, `iat` and `jti` are present.

**What changes.** Every EKS cluster has an OIDC issuer of its own, and that URL appears as `iss` in the tokens the cluster projects. The team looks up the new one:

```bash
aws eks describe-cluster \
  --name <cluster-name> \
  --query "cluster.identity.oidc.issuer" \
  --output text
```

The result has a form like `https://oidc.eks.us-west-2.amazonaws.com/id/6FA42E7BFDE8549CB...`. The team registers it with Anthropic as another federation issuer, because one issuer is registered per cluster and its URL must exactly match the token's `iss`.

**What does not carry over to Lambda.** Projected tokens work only inside a pod. The function has to take the other AWS route and call STS `GetWebIdentityToken`, which costs two more AWS configuration steps than the projected route but works wherever the workload has AWS credentials: Lambda, EC2, ECS and EKS.